The owner of a bike shop sees lower ratings and fears her mechanics are doing poor repairs. The example report for the review-reputation skill, in Anthropic's small-business plugin, shows how to separate that cause from others. It groups feedback into themes, and each theme has a signal count and verbatim customer quotes tagged with origin and date, plus the star rating for reviews. The sample business, Okonkwo Mechanical, has three themes: parts waits with no updates (11 signals), scheduling double-bookings (6 signals), and the techs themselves, consistently praised (9 signals). One quote reads "Great install, terrible scheduling. Two reschedules." and is tagged [Yelp, 3★, Jul 2]. Because the positive theme sits beside the negative ones, the report can conclude: "The rating drop is not about the work." Every low review in the window concerns waiting or scheduling.